**Q: My coding agent does dozens of routine turns and hits maybe a few hard decisions. Is there a Claude pattern where a cheaper model drives and only asks for help sometimes?**

That is the advisor strategy on the Claude Platform. A smaller model, called the executor, runs the agent loop and escalates on demand to a frontier model, the advisor, which it consults for plans and corrections.

The strategy fits serial work that is hard in spots, and a coding agent with many turns between a few real decisions is the typical case. What you spend on the frontier model scales with how often the executor gets stuck.

You enable it by adding the advisor tool, a beta feature, to your request. Measure how often the executor consults, since an advisor can help only when it is asked.